How do you know the agent has finished? At a veterinary scheduling startup, Tomasz guessed: his script asked an agent for a staging deploy and a release note, waited half a minute, and quit. Some runs were cut short.

Claude Managed Agents (beta, header `managed-agents-2026-04-01`) reports the end of a turn on the session's event stream. Anthropic's Python tutorial client for async tools, where a custom tool runs in the background while the client messages the agent, watches for `session.status_idle`:

```python
case "session.status_idle":
    if event.stop_reason.type != "requires_action":
        print(f"Session idle: {event.stop_reason.type}")
        break
```

When the stop reason type is `end_turn`, the program's final line reads `Session idle: end_turn`, and that line means the turn is over. An idle event with `requires_action` does not end the turn. It means a call is waiting on the client, so the loop keeps reading.